Claude Opus 5.6 is an Anthropic model built for long-running agentic coding and knowledge work. It launched on December 21, 2026, and requests select it with the model ID `claude-opus-5-6`. Pricing is quoted per MTok, meaning per million tokens: input costs $4 USD per MTok, and output costs $20 USD per MTok.